**Q: Header already set on the request. Append or overwrite? (Contributing to anthropic-sdk-typescript.)**

It depends on what the header holds. The CLAUDE.md contributor file of anthropic-sdk-typescript gives one rule for each kind. A header that holds a list is appended to and de-duplicated, not overwritten: the new entry joins the existing ones, and an entry that is already present isn't repeated. A header that holds one value is replaced, not appended to, so that it is never sent twice. Decide first whether the header is a list or a single value, then apply the matching rule.